**The PowerPoint Skill's instructions and when they load**

The PowerPoint Skill (`pptx`) is a pre-built Agent Skill whose full instructions are loaded once a task calls for them. In a Messages API request to `claude-opus-5-6` with `pptx` in `container.skills` and code execution enabled, a user message asking for a presentation leads Claude to match the task to this Skill automatically. Claude then loads the full instructions and runs the Skill's code to build the presentation. Loading those instructions is the second level of progressive disclosure, the staged approach whose first level is only each Skill's name and description.